**A paused task on the computer, its settings in the cloud**

A paused local copy of a scheduled task, paired with a version that runs in the Claude Enterprise organization, is what remains after Claude Desktop has moved that task to the cloud. The files the task works with stayed where they were during the move. What traveled was the task's configuration (name, prompt, model and schedule, for example) plus the paths pointing to its folders and files. File contents reach Anthropic later, when a run reads them, rather than as part of the cloud move itself.